# Worked Example: A 400 Error from Web Tools in Claude Managed Agents for Amazon Bedrock

A developer using the beta Claude Managed Agents API for Amazon Bedrock tries to create an agent with this call:

```
POST /anthropic/v1/agents
```

The agent's tools include `agent_toolset_20260401`, the agent toolset. Wanting the agent to have no web search, the developer adds an entry to the tool's `configs` that names `web_search` and sets `enabled: false`. The API answers with a 400 error.

**Cause.** Neither `web_search` nor `web_fetch` is supported on Amazon Bedrock. A `configs` entry of an `agent_toolset_20260401` tool that names either one makes the request fail with a 400 error, and this holds even when the entry disables the tool.

**Fix.** The developer deletes the entry. It was not needed, since the toolset on Bedrock consists only of `bash`, `read`, `write`, `edit`, `glob` and `grep`. With neither web tool named in `configs`, this cause of the error is gone, and the create request can be sent again.

**Follow-up calls.** After the agent exists, the developer has four more operations available:

```
GET  /anthropic/v1/agents
GET  /anthropic/v1/agents/{agent_id}
POST /anthropic/v1/agents/{agent_id}
POST /anthropic/v1/agents/{agent_id}/archive
```

In order, these list agents, get the one agent whose ID is `{agent_id}`, update that agent, and archive it. Creation and listing share the path `/anthropic/v1/agents`, with `POST` for the first and `GET` for the second.